Grace supervises a translational research team and needs a summary analysis for an internal meeting. She has no time to do the steps herself, but she has a clear idea of what acceptable work looks like and will not circulate anything below it.

The AI Fluency for Scientists (beta) course from Claude Academy names this role "You at the back". The AI handles the whole workflow and drafts the work from start to finish, and the scientist's job is to review it. Nothing goes out until it meets the standard the scientist set. Grace would let Claude produce the full draft and send it on only after her review finds it meets that standard. As in all five roles the course describes, she is still accountable for what leaves her desk.